**Six federated learning skills, grouped by task**

Three skills for code conversion, two for Auto-FL, and one for diagnosis make up the six skills shown as included in a Claude marketplace plugin for federated learning. Conversion is handled by `nvflare-convert-huggingface`, `nvflare-convert-lightning` and `nvflare-convert-pytorch`. The Auto-FL pair consists of `nvflare-autofl` for optimization and `nvflare-autofl-report` for reporting. Questions about why a job failed go to `nvflare-diagnose-job`. The plugin that lists all six is NVIDIA FLARE (NVFLARE).